Someone from a partner company can ask Claude Tag to read or edit what it remembers in the Slack Connect channel your workspace shares with them, and Claude can do so, just as for anyone else it answers there. A request that depends on workspace notes won't work, because reading and saving them are both unavailable in that channel. Claude's memory in a Slack Connect channel consists solely of that channel's own notes.